A garden-supply shop's GitHub Actions job lists accounts and then lists rules with two `ant` commands, and Anthropic rejects the second. The developer tries swapping command-line options for environment variables, with the same result.

Both methods behave alike in Claude Platform's Workload Identity Federation. The `ant` CLI accepts `--federation-rule`, `--organization-id`, `--service-account-id` and `--identity-token-file`, or the matching environment variables, and with either one every command exchanges the identity token again. By default, Anthropic accepts an identity token with a `jti` claim only once. GitHub Actions tokens carry that claim, so a second command presenting the same token is refused.

A workload that runs more than one `ant` command should use a federation profile. The profile caches the access token between commands, so the second command doesn't have to present the spent token.